**Q: After skill-creator computes the averages for a benchmark, does anything look for problems the averages could be covering up?**

Yes, that is the analyst pass. In Anthropic's skill-creator skill (claude-plugins-official repository), Claude reads the benchmark data after aggregation and surfaces patterns that the aggregate stats might hide. Three examples are named. One is non-discriminating assertions, which are checks that always pass regardless of the skill. Another is high-variance evals, which are possibly flaky. The third is time/token tradeoffs. For what to look for, Claude is directed to the "Analyzing Benchmark Results" part of `agents/analyzer.md`. The pass happens before the viewer is launched, and analyst observations appear in the viewer's "Benchmark" tab.